**Q: I've been an advisor a long time and mostly care about planning. What does the Claude for Financial Advisors sample prep doc give me there?**

Look at Planning Opportunities in the plugin's fictional Miller sample of `/pre-meeting` output. It lists topics to discuss, model or flag: whether to rebalance equities that are 5 points over target, a partial Roth conversion worth modeling while Jordan's consulting income is down, 529 funding for a grandchild, and Casey's age-59½ milestone, marked "no action, just flag". It ends with a plan snapshot from the planning platform, showing the plan's last-updated date (2026-05-14), net worth ($3.2M), probability of success (81%) and goals (retirement at $150,000 a year, starting 2030). All of those values are illustrative.